**Q: We rent rooms, so our price field is a nightly rate rather than "price." Anything I need to configure in the commerce-agents merchant agent?**

A: Add that field's name to `price_bearing_fields` on the merchant config. The backends guide in Anthropic's commerce-agents repository gives this warning for any domain whose price field goes by another name, and it cites a nightly rate and a fare as examples. If the name is missing from `price_bearing_fields`, the price cap is not checked for that field. A travel or transport backend should therefore list its own price field name there before staff start staging rate changes through the merchant agent.